# Tutorial: a train timetable tool for Claude in PHP

Suppose a travel site wants Claude Opus 5.6 to answer questions about departures. The Anthropic PHP SDK's tool runner (beta) can call a lookup function on Claude's behalf and send the result back.

**Describe and implement the tool.** `Anthropic\Lib\Tools\BetaRunnableTool` has two named arguments. `definition` is an array with `name`, `description` and `input_schema`, and the schema contains `type`, `properties` and `required`. `run` is the closure that does the work.

**Decide which inputs are mandatory.** Only `station` goes in `required`. Omitting `service` from that list is what makes it optional, and its `enum` names the allowed values.

**Start the runner.** `toolRunner` accepts `maxTokens`, `messages`, `model` and `tools` as named arguments.

```php
<?php

use Anthropic\Client;
use Anthropic\Beta\Messages\BetaTextBlock;
use Anthropic\Beta\Messages\BetaToolUseBlock;
use Anthropic\Lib\Tools\BetaRunnableTool;
use Anthropic\Messages\Model;

$client = new Client();

$nextTrain = new BetaRunnableTool(
    definition: [
        'name' => 'next_train',
        'description' => 'Get the next departure from a station.',
        'input_schema' => [
            'type' => 'object',
            'properties' => [
                'station' => ['type' => 'string', 'description' => 'Station name'],
                'service' => ['type' => 'string', 'enum' => ['local', 'express']],
            ],
            'required' => ['station'],
        ],
    ],
    run: fn (array $input): string => json_encode(['departs' => '14:05']),
);

$runner = $client->beta->messages->toolRunner(
    maxTokens: 1024,
    messages: [['role' => 'user', 'content' => 'When is the next train from Ghent?']],
    model: Model::CLAUDE_OPUS_5_6,
    tools: [$nextTrain],
);

foreach ($runner as $message) {
    foreach ($message->content as $block) {
        if ($block instanceof BetaTextBlock) {
            echo $block->text, "\n";
        } elseif ($block instanceof BetaToolUseBlock) {
            echo "[Tool call: {$block->name}]\n";
        }
    }
}
```

**Read the output.** A message holds content blocks of different kinds. A `BetaTextBlock` carries Claude's words in `text`, while a `BetaToolUseBlock` carries the called tool's `name`. The fixed departure time is a placeholder for a real timetable query.